**Skills in Claude Managed Agents on Amazon Bedrock**

Skills are folders in Claude Managed Agents on Amazon Bedrock (beta). A skill folder can live in the sandbox, which is where the session's built-in tools run. When the sandbox is Amazon Bedrock AgentCore Runtime, a skill folder can also live in Amazon S3. The platform has no Skills API, and it provides no prebuilt skills, so instructions for the Claude API that depend on either one don't carry over.